**Which interface fonts does Claude offer?**

*Longtime user here. I use OpenDyslexic in my other tools. Is it available in the Claude app, and what else is on the menu?*

OpenDyslexic is available. It is one of five choices for the Interface font setting in the Claude app:

- Default
- Anthropic Sans
- System
- OpenDyslexic
- Atkinson Hyperlegible Next

Interface font is found in Settings > Appearance, or in Settings > General if you have the older Settings layout. To have Claude's responses appear in OpenDyslexic too, select it as the Interface font and then set Response font to Match interface.